On a Claude Managed Agents scheduled deployment, `async_tools` can be edited, which sets it apart from the same field on a session, where it is create-only. The deployment accepts the field on both create and update. Every run's session copies the deployment's value, so an edit applies starting with the next run. The field decides whether the agent can keep working while its tool calls run.